Consider a migration with many separate pieces that could proceed in parallel and ought to finish sooner than one agent would manage. Work of this shape, like audits, cross-checking and deep research, belongs to the broad class of tasks needing more than one agent. In Claude Managed Agents (beta), the approach for most such tasks is a dynamic workflow, a program the agent writes to run many agents. Since all of those agents use tokens, pair it with a session budget, which limits what the session spends, runs included.